`cmek_feature_unsupported` and `cmek_key_disabled` are the specific error codes of `GET /v1/organizations/claude_code/managed_settings/rbac_group_default`, the Claude API endpoint that retrieves default Claude Code managed settings (beta, Claude Enterprise organizations only). Both come with HTTP status 400, and each appears as the value of `error.details.error_code` in the response body. The endpoint can return the general HTTP errors as well.